`serverTools:` is the `ClaudeLanguageModel` parameter that configures server tools in Claude for Foundation Models, the beta Swift package for Apple platforms. Server tools are web search, web fetch and code execution. They execute on Anthropic's infrastructure within a single round trip, leaving the framework nothing to call on the device.

```swift
let model = ClaudeLanguageModel(
  name: .sonnet5,
  auth: auth,
  serverTools: [
    .webSearch(maxUses: 5),
    .codeExecution,
  ]
)
```